**Where on disk do Claude Agent SDK conversations end up?**

Claude Code stores sessions, including those created through the Agent SDK in Python or TypeScript, as `.jsonl` files under `~/.claude/projects/<encoded-cwd>/*.jsonl`. The `<encoded-cwd>` part is a directory name derived from the absolute working directory, with each non-alphanumeric character turned into `-`. For an agent run in `/Users/me/proj`, that means looking in `~/.claude/projects/-Users-me-proj/`.

The base location changes when the `CLAUDE_CONFIG_DIR` environment variable is set. In that case the session directories are under `$CLAUDE_CONFIG_DIR/projects/` instead, so check that variable if the files are missing from `~/.claude/projects/`.